**Approving tools and file edits in advance**

When an agent should use certain tools and change files with approval granted automatically, the Claude Agent SDK covers the two needs with two settings. Advance approval for specific tools such as `Read` and `Glob` comes from listing them in `allowed_tools` (Python) or `allowedTools` (TypeScript). Automatic approval of file changes comes from the `"acceptEdits"` value of `permission_mode` (Python) or `permissionMode` (TypeScript).

```python
ClaudeAgentOptions(
    allowed_tools=["Read", "Glob"],  # Auto-approve these tools
    permission_mode="acceptEdits",  # Auto-approve file edits
)
```